**Q: I thought Claude Code alone decides when to use subagents. Do I have no say in it?**

You do have a say. Claude Code calls subagents (agents with their own fresh context windows) automatically, but you can also ask for one explicitly. Anthropic's April 2026 session management guide shares the mental test used at Anthropic: "will I need this tool output again, or just the conclusion?" Work where only the conclusion matters suits a subagent.

Two of the guide's sample requests:

- "Spin up a subagent to verify the result of this work based on the following spec file"
- "Spin off a subagent to write the docs on this feature based on my git changes"

A third has a subagent read another codebase and summarize how it implemented the auth flow, after which Claude implements it the same way.